**Putting hand-picked backups behind `claude-opus-5-5`**

A developer has evaluated two older Opus models and wants them, in a fixed order, to receive requests that `claude-opus-5-5` refuses. In the Python SDK, each becomes a dictionary with a `model` key:

```python
response = client.beta.messages.create(
    model="claude-opus-5-5",
    max_tokens=1024,
    fallbacks=[{"model": "claude-opus-5"}, {"model": "claude-opus-4-8"}],
    messages=[{"role": "user", "content": "Explain bounds checking in C."}],
    betas=["server-side-fallback-2026-07-01"],
)
```

Only models permitted as fallbacks for the requested model can be listed, and per-attempt settings such as `max_tokens` can be changed in an entry. This is the named-model form of server-side fallback, in beta on the Claude Messages API.